ThoughtSpot Spottercode is a plugin listed in the Claude marketplace on claude.com, and its subject is ThoughtSpot developer documentation. The listing describes it in one line: "ThoughtSpot developer documentation — search Visual Embed SDK, REST API v2, and developer guides". Users of the plugin can therefore search three areas of that documentation: the Visual Embed SDK, the REST API v2 and the developer guides.